One email was all it took to convince a freight broker's developer. He cut the instructions in his Claude API quote-drafting tool, sent a single shipment request through both versions, saw the reply come back sooner, and started writing "faster quotes" in the release notes.

That timing tells him how long the request took and nothing about whether the quote was any good. On the Claude API, timing one request shape is a legitimate, cheap way to see the speed effect of a shorter prompt, caching or a per-call setting. The change still has to meet the project's eval, the task set that scores answer quality, before anyone calls it a win. A win needs both findings on this workload: quality held, and the wait fell. If the broker has no eval, the edit stays a proposal and its timing is labeled "quality not checked".